A research computing lead at a university gave a student workspace its own throughput setting for one term. The term is over, and she wants to remove that special setting. Next month she may need a new one for a different lab.

Both jobs go through one endpoint in the Claude API's beta organization endpoints: Set Workspace Rate Limits. It sets or clears rate-limit overrides, and each call covers one rate-limit group in one workspace.

```
POST /v1/organizations/workspaces/{workspace_id}/rate_limits/{rate_limit_id}
```

The path takes two values, `{workspace_id}` and `{rate_limit_id}`. Clearing an override uses this same `POST` endpoint, just as setting one does. Since a call handles a single rate-limit group, changing overrides for two groups takes two calls. To review the workspace's rate limits, she uses `GET /v1/organizations/workspaces/{workspace_id}/rate_limits`.